# Render sites: where a Claude Code mod draws

A mod is a Claude Code plugin whose JavaScript code file registers hooks on Claude Code events. Mods can put their own interface on screen, including panes, a band above the prompt, buttons and text fields. They can also alter parts of the interface that Claude Code draws anyway. Drawing is interactive: a mod responds to presses and input, and it can hold state from one redraw to the next and from one session to the next.

The central term is *render site*, which means any place a mod is allowed to draw. A pane is one, the band above the prompt is another, and so is the spinner. Just before Claude Code draws a render site, it fires the `ui.render` event. The mod's hook for that event returns what should appear there.

In a terminal session with fullscreen rendering, the places fall into two groups.

**Things a mod can add**

- a pane, shown as a sidebar on the right
- a toast at the top right of the transcript
- a log line in the transcript
- a band above the prompt
- a status line under the prompt

**Things a mod can redraw**

- messages
- tool call rows
- the spinner

The prompt is in neither group, because it belongs to Claude Code.

A pane's position depends on the terminal. It sits beside the transcript as a sidebar when the terminal is wide and in fullscreen rendering. In any other case, a narrower terminal for example, Claude Code shows it as a framed region above the prompt.